Older context in a long computer-use session can be summarized by the server. Anthropic's computer-use-best-practices demo (anthropics/claude-quickstarts) arranges this with a threshold, `autocompaction_trigger_tokens`: the summary is produced once the input token count passes it. Only supported models, listed as Sonnet/Opus, get this treatment. The API feature doing the work is `compact_20260112`, and the demo's on/off field for it is `enable_autocompaction`, which starts out as `true`.